**Q: I grouped the Claude Enterprise cost report by `claude_tag_user_id`. The IDs don't match our claude.ai users, and the named users add up short. Bug?**

Both results are expected. In `GET /v1/organizations/analytics/cost_report`, that field holds a Slack user ID such as `U0123ABCDEF`, not a claude.ai user ID, and is populated only when it is in `group_by[]`. It is null for usage outside Claude Tag (Claude in Slack) and for Claude Tag usage not attributed to a single user, such as `monitoring` and Claude-initiated `proactive` usage. Per-user rows can therefore sum to less than the Claude Tag total. It cannot be combined with `group_by[]=rbac_group_id` or the `rbac_group_ids[]` filter.

This legacy endpoint needs a Claude Enterprise plan and `read:analytics`; new integrations use `GET /v1/organizations/analytics/cost`.